**Which memory tools does a Managed Agents agent on Bedrock get, and which ones can change data?**

The `memory_toolset_20261030` toolset for Claude Managed Agents on Amazon Bedrock (a beta API) contains seven tools. Three of them only read: `memory_list`, `memory_read` and `memory_search`. The other four write: `memory_write`, `memory_str_replace`, `memory_append` and `memory_delete`. The split matters when you attach stores to a session. Any memory tool needs the session to have a `memory_store` resource and needs the agent's toolset entry to enable it, but the four writing tools are offered only if a store is also attached `read_write`.